**In Anthropic's log-wrapper.sh example for Claude Code hooks, a missing tool name just gets logged as "n/a", correct?**

Correct. `log-wrapper.sh` is the example debugging script from Anthropic's December 11, 2025 article on configuring Claude Code hooks, and it uses jq to pull two fields out of the JSON that the hook receives on stdin, which it has stored in `INPUT`:

```bash
TOOL=$(echo "$INPUT" |
 jq -r '.tool_name // "n/a"')
EVENT=$(echo "$INPUT" | jq -r '.hook_event_name // "n/a"')
```

Each expression falls back to "n/a" when its field is missing, and that value goes into the log line. The fallback is useful for the tool name, because `tool_name` is sent to tool-related hooks, while `hook_event_name` is one of the common fields in hook input.